# Turning a regulation into a gap list: the reg-gap-analysis skill

The reg-gap-analysis skill belongs to the AI Governance plugin in Anthropic's claude-for-legal repository. It compares a new AI regulation with a company's current governance posture. Claude is told to work from each regulation's currently operative text rather than from hardcoded reference tables for specific regimes. The research establishes which obligations attach to the company's role (provider/builder, deployer, importer or distributor), which tier the system occupies under the regime's own classification, which dates are live and which are phasing in, and whether delegated acts, implementing acts or regulator guidance affect interpretation. Primary sources get pinpoint references, and ambiguity is flagged for attorney judgment.

Step 2 of the workflow extracts requirements. Claude reads the regulation, guidance or summary and enters every substantive requirement in a table of number, requirement, citation and category. Eight categories are available:

- **Transparency:** disclosures about AI use to users, employees or affected parties.
- **Impact assessment:** documentation required before deployment.
- **Human oversight:** mandatory human review, override or appeals mechanisms.
- **Accuracy / testing:** bias testing, accuracy documentation, validation.
- **Governance:** registration, record-keeping, designated responsible persons.
- **Vendor flow-down:** obligations passed down to, or up from, AI vendors.
- **Prohibited practices:** outright bans on specific AI capabilities or uses.
- **Rights:** what affected parties can request or invoke.

Step 3 sets each row against current state. An entry records what the regulation says and what the company does now, according to the plugin's CLAUDE.md practice profile, AI policy, use case registry or assessment practice. It rates the gap None, Partial or Full, then gives the effort to close and the non-compliance risk (penalty range, enforcement likelihood, reputational). For Partial or Full gaps, the missing piece must be specific: "no human review step is documented for [use case category]" qualifies, and "more documentation" does not.